**Q: I manage a few projects and I'm trying to picture what I'd actually do with Slack connected to Claude. What does Anthropic suggest?**

A: Anthropic named four uses for the Slack connector, which lets the Claude apps search a Slack workspace, when it launched on October 1, 2025. Meeting preparation covers reviewing Slack discussions, pulling relevant documents and creating briefings with recent updates and key decisions. Project coordination means searching across channels to gather status updates, identify blockers and summarize progress. Onboarding support helps new team members understand ongoing projects through channel history, shared documents and related email threads. The fourth use is creating documentation, where Claude formalizes team discussions into documents, drawing context from conversations and relevant background materials.